**Q: Why does the MCP tunnel setup spell out so many extensions when creating the CA? What exactly is it generating?**

The mcp-tunnels plugin's `/create-docker-mcp-tunnel` command generates a self-signed CA (certificate authority) that you control. It uses an RSA 2048 key, is valid for 3650 days, and has the subject `/CN=mcp-tunnel-ca`:

```bash
openssl req -x509 -newkey rsa:2048 -nodes \
  -keyout data/ca.key -out data/ca.crt \
  -days 3650 -subj "/CN=mcp-tunnel-ca" \
  -addext "basicConstraints=critical,CA:TRUE" \
  -addext "keyUsage=critical,keyCertSign,cRLSign" \
  -addext "subjectKeyIdentifier=hash"
```

The three `-addext` flags are explicit so that the CA satisfies the Anthropic MCP tunnel's certificate requirements regardless of the defaults in your distro's `openssl.cnf`.